No special field turns a custom tool into a slow one on the Claude Messages API. To let a test runner finish in the background, define it like any other tool, and say in plain words that it is slow if you want to: "Run the test suite of one package. A run takes minutes." A call becomes async through its results, starting with one whose `status` is `"running"`. The single declaration that async tools add is the wait tool, type `wait_20261101`. Claude is told its 600-second maximum, and the application enforces it.

```json
{"type": "wait_20261101", "name": "wait", "max_wait_seconds": 600}
```